Private documents, patient data and non-public FDA correspondence are out of reach for the Claude marketplace's Arca plugin, which searches public records and cannot file reports or submissions. What it produces is meant as research material and is not medical advice. These restrictions are stated for Arca Life Sciences, whose marketplace title is Arca FDA, Trials & PubMed.